Two outside services connected to a research assistant both offer a tool called `search`, and the team lead can't tell from her charts which service is the slow one.

OpenTelemetry tool spans from the Claude API settle this. On API spans, an MCP tool's `gen_ai.tool.name` omits the server, but `anthropic.mcp.server.name` holds the name of the tool's MCP server. On the Messages API, its value is the `server_name` of the `mcp_tool_use` block. Among tool spans, only the API's spans for MCP tools have this attribute, so a tool span from the Anthropic SDK won't carry it.

A related attribute groups tools by toolset. `anthropic.toolset.name` holds the `toolset_name` of the `tool_use` block, such as `computer`, when the block has one. She groups her MCP tool spans by server name plus tool name.